**Q: Our sales and product numbers sit in a warehouse, and I don't write SQL. Is there something in Claude that can turn a plain question into a chart or report?**

Claude Data does this. It takes questions about your company's data and produces dashboards, data stories, narrated short videos, and letters. You first connect a data warehouse, or another app that holds your data. Then you ask your question in everyday language. Claude writes the queries itself and builds the result, so you don't need to write them. A request such as "Show weekly signups for the last six months, split by plan" is enough to start. Claude Data is available on Pro, Max, Ultra, Team, and Enterprise plans.